**Which environment variable does my webhook receiver need?**

*I'm writing the deployment config for a teammate's Rust service that receives Claude Managed Agents webhooks. I don't know Rust. He gave me a signing secret and said the SDK "just finds it." Under what name?*

Name it `ANTHROPIC_WEBHOOK_SIGNING_KEY`:

```bash
export ANTHROPIC_WEBHOOK_SIGNING_KEY="<your signing secret>"
```

The Rust SDK's `Client::from_env()` reads the webhook signing secret from that variable. The service then checks each incoming delivery with this beta method:

```rust
let event = client.beta().webhooks().verify(&body, &headers)?;
```

That call uses the secret to check the delivery, verifying its signature and timestamp, and returns the parsed event. The secret isn't among its arguments, which are the raw request body and the headers. Confirm with your teammate that the service builds its client with `Client::from_env()`, and set the variable in that process's environment.